**`thread.parse(...)`**

`thread.parse(...)` is the call that returns a parsed structured output result from the message thread helper in the Python and TypeScript SDKs. The output format must be supplied when the helper is created, since no later turn can change it. The helper manages message threads, a Claude API beta (`message-threads-2026-08-12`) that keeps a conversation on the server briefly so that later turns send only their new messages.